# Self-test: four beta header cases in Claude Managed Agents

Claude Managed Agents is a beta product whose requests are enabled by beta headers. Decide what happens in each case, then read the answer.

**Case 1.** A developer calls a memory store endpoint through `client.beta.memory_stores` in the Anthropic SDK and, to be safe, also adds `managed-agents-2026-04-01` by hand.

*Answer:* The request fails with a 400. The SDK already sends `agent-memory-2026-07-22` on that namespace, so the manual addition puts two headers on a memory store request, a combination that is rejected. The extra value has to be removed.

**Case 2.** After fixing case 1, the developer reasons that attaching the memory store to a session should also use `agent-memory-2026-07-22`.

*Answer:* The reasoning is wrong. Attachment counts as a session call, and session calls use `managed-agents-2026-04-01`, whatever is being attached.

**Case 3.** An older service still sends `files-api-2025-04-14` to the Files API and `skills-2025-10-02` to the Skills API.

*Answer:* Its requests continue to work. Both APIs are out of beta, but a request that carries one of these old headers receives the old beta response shape.

**Case 4.** An operator wants the files of one session and types this into the `ant` CLI:

```bash
ant beta:files list --scope-id "$SESSION_ID"
```

*Answer:* The command is incomplete. Filtering by session requires the Managed Agents beta value, given as a flag:

```bash
ant beta:files list --scope-id "$SESSION_ID" --beta managed-agents-2026-04-01
```